For a preflight check or a debugging pass on an Electron app that embeds the Zoom Meeting SDK, there is a 5-minute checklist in a file named `RUNBOOK.md`. Separate troubleshooting documents deal with common issues, with version drift, and with deprecated features and contradictions. All four files accompany one skill in the partner-built Zoom plugin in Anthropic's knowledge-work-plugins GitHub repository, the Electron skill `zoom-meeting-sdk-electron`.